OpenArt gives its users access to four kinds of models in one workspace: image, video, audio and 3D. Its listing on the Claude Marketplace calls these models "cutting-edge" and presents the capability under the heading "Use the leading models". OpenArt itself is an AI video agent platform whose agents are powered by Claude.